Claude Platform on AWS offers zero data retention (ZDR, meaning Anthropic's Legacy ZDR arrangement) on request. To have it enabled, contact your Anthropic account representative. HIPAA readiness, Anthropic's arrangement under which data can be retained with safeguards that protect protected health information (PHI), is also available on Claude Platform on AWS, and the platform has its own requirements for it.